After an Owner of a Claude Team or Enterprise organization adds a new source of plugins, the result appears in two places in **Organization settings**. The individual plugins are listed on the **Plugins** page or the **Inventory** tab, depending on the layout. The source itself, called a plugin marketplace, has its own entry under **Marketplaces**.